**Where the kickoff message of a nightly job lives**

A small online bookshop has a Claude agent write an inventory digest each night. The developer wants the request that opens every run to be editable in a pull request, next to the job's configuration.

In Claude Managed Agents this is a deployment file, synced by the `ant apply` command of Anthropic's `ant` CLI (2.18.0 or later). A deployment is a Markdown file such as `deployments/nightly.md`. Its frontmatter is the deployment create body, and its Markdown body is the message that starts each run. This excerpt shows only the two reference fields and the message:

```markdown
---
agent: ../agents/summarizer.md
environment_id: ../environments/cloud.yaml
---

Write tonight's inventory digest.
```

The references are paths relative to the deployment file, and `ant apply` fills in the IDs. Agent files use the same layout, but there the body is the system prompt.